`allow_any_value` has two settings on a tag key, the category part of a Claude Enterprise project tag (beta), and each matches a label in claude.ai:

* `false` appears as **Predefined values only**. Projects can take just the values on the tag key's list.
* `true` appears as **Any value**. Projects can take any valid value, with archived values as the exception.